Malformed JSON is, by the skill's own account, almost always the reason a Word render fails, so the remedy is to correct the lesson file `lesson.json` and run the render command again:

```bash
bash scripts/render_all.sh lesson.json "$OUTPUT_DIR"
```

That troubleshooting instruction is given to Claude for errors from `render_all.sh` on the Word path of `k12-lesson-plan-creation`, the lesson-planning skill in the anthropics/k12-teacher-skills repository on GitHub.